A librarian who codes on the side is building a Python script to tidy catalog records with the Claude Agent SDK. It dies before doing any work and prints a line ending in a system complaint she doesn't recognize.

The Python SDK runs the Claude Code command-line program (the CLI) as a subprocess. When it finds a file at the resolved CLI path but can't launch it, it raises a `CLIConnectionError`:

```
Failed to start Claude Code: <detail>
```

The `<detail>` part is the operating system's own error, so that text tells her why the launch was refused. A file does exist at the path, and it couldn't be started.

Her colleague's TypeScript version reports the same kind of failure differently. The TypeScript SDK rejects the message iteration with an error that carries no SDK class, and its wording differs from Python's.